A conference attendee who teaches software engineering wants to show students what a written brief looks like when an automated agent, not a person, has to build a whole application from it. Anthropic's GitHub repository anthropics/riv2025-long-horizon-coding-agent-demo contains one. The repository was built for the AWS re:Invent 2025 demo and is now archived, so it gets no updates, bug fixes or security patches and is provided as-is for reference.

The file to open is `prompts/canopy/BUILD_PLAN.md`. It specifies Canopy, a JIRA-like project management application, for an autonomous coding agent to build. The plan describes the interface page by page, including a sprint planning view, a roadmap view, a reports dashboard, project settings, global search, user profile settings and a keyboard shortcuts reference. Each page is written as lists of required elements and behaviors.